# Questions about mid-task input in a Claude Haiku 5.5 or Claude Sonnet 5.5 agent

These answers concern a harness, the code that runs Claude's tool loop on the Claude API, when new text shows up while tools are running.

**The user typed "skip the tests" during a tool call. Can I forward that as a system message?**
Avoid it. Claude Haiku 5.5 and Claude Sonnet 5.5 are trained against prompt injection arriving through tool results, and a system message directly following a tool result can be taken for untrusted text and ignored. Add the words as a `text` block behind the final `tool_result`, inside that same `user` message.

**My harness has a reminder of its own at that moment. Can it share the block?**
Never. The reminder becomes its own mid-conversation system message, placed after that `user` message. On Claude Sonnet 5.5, also avoid repeating it after each tool result, since that model can ignore instructions and reminders sent that often.

**Does either placement endanger earlier thinking?**
No. The preserved-thinking check asks whether the conversation ahead of a replayed `thinking` block is unchanged, and both forms only append.

**The user hands over a style guide they expect Claude to obey. Where does it go?**
A user message is fine. An instruction file that you alone control may go in a system message.

**What about a `CLAUDE.md` or stored memory that other people can edit?**
If your user would not expect Claude to trust it, a `tool_result` block is its only home, from the first version on. A system message is out because Claude follows it as your own instruction. User-message text is out too, and so is `system` in a new conversation.